**I've heard that Claude can work on many ClickUp tasks at once through the connector instead of one by one. Is that correct?**

That is correct. The ClickUp connector for Claude, as listed in the Claude marketplace, has two tools for multiple tasks: `clickup_create_bulk_tasks` and `clickup_update_bulk_tasks`. One creates tasks in bulk and the other updates them in bulk. Individual tasks are handled by a separate set of three tools, which are `clickup_create_task`, `clickup_get_task` and `clickup_update_task`. Creating and updating therefore each come in a single-task form and a bulk form, while `clickup_get_task` is the tool for fetching one task.